Tool Inspection and Developing Understanding are steps 2 and 3 of the evaluation process in the mcp-builder skill's MCP Server Evaluation Guide, in Anthropic's anthropics/skills repository. In Tool Inspection the author lists the tools available in the MCP server and studies their input/output schemas, docstrings and descriptions, without calling the tools at this stage. Developing Understanding repeats step 1 (reading the target API's documentation) and step 2 multiple times, refining the author's understanding so that they can create reasonable, realistic but very challenging tasks.